**Arguments of `anthropic_beta_tunnels`**

The `anthropic_beta_tunnels` data source, part of the public beta Anthropic Terraform provider (`anthropics/anthropic`), accepts three arguments and requires none of them. `betas` is a List of String with extra values for the `anthropic-beta` header. `include_archived` is a Boolean that decides whether archived tunnels are returned. `max_items` is a Number that caps how many items are fetched. Any combination can be set, or the block can stay empty.

```hcl
data "anthropic_beta_tunnels" "sample" {
  include_archived = true
  max_items        = 10
}
```